Confirming that a Claude API message thread is really active takes two checks. A thread lets calls after the first send only their new messages and is set through the `thread` field. First, inspect a request as it was sent, because an SDK helper or tool runner can add `thread` without the application code doing so. Second, look at the byte size of the conversation's second request, which shows whether the API accepted `thread`.